The AI Lawyer plugin, according to its Claude marketplace listing, can act on three kinds of item: documents, conversations and cases. For those that are authorized, it can read them, create them, update them and permanently delete them. The listing adds a second set of abilities that apply to agreements, which the plugin can draft, revise and export.